Reviewing a pull request, tech lead Marcus sees a one-line change that lets a Claude agent's isolated commands talk to Docker on a Mac. The author calls it a harmless convenience.

The change uses `allowUnixSockets`, a macOS-only list of Unix socket paths under the `network` key of the Python Agent SDK's sandbox settings, empty by default:

```python
sandbox_settings = {
    "enabled": True,
    "network": {"allowUnixSockets": ["/var/run/docker.sock"]},
}
```

Marcus has reason to push back. The `allowUnixSockets` option can grant access to system services that reach outside the sandbox. Allowing `/var/run/docker.sock` effectively grants full host system access through the Docker API, which bypasses sandbox isolation even though `enabled` is `True`. His review should ask whether the socket is strictly necessary, remove it if it is not, and make sure the team understands the security implications of each socket left on the list.